Three different bucket names and two regions later, a developer at a hotel-concierge chatbot company still can't get Anthropic to accept a Google Cloud Storage bucket for the workspace's safety data.

The request body may not be the problem. Customer-owned storage is part of Enterprise Frontier Safeguards (beta), and some Admin API registration failures concern the organization. Check `error.details.error_code`:

- `grant_required`: Anthropic hasn't approved your organization to use customer-owned storage. The Admin API troubleshooting guidance says what to check before you contact your Anthropic account team.
- `organization_not_eligible`: Anthropic doesn't offer customer-owned storage to your organization. Read the `message`, which gives the reason or asks you to contact the account team.
- `provider_not_allowed`: customer-owned storage on Google Cloud Storage isn't available for your organization. Contact your Anthropic account team.